**Loading only some of Claude Code's setting sources**

Claude Code lets you name, at launch, which of three setting sources to load: `user`, `project`, and `local`. You write the ones you want as a single list separated by commas. To load user and project settings while leaving `local` off the list, the value is `user,project`. That list goes to the `--setting-sources` flag, which makes the full command `claude --setting-sources user,project`.